**`batches.cancel` versus `batches.delete` (Anthropic TypeScript SDK)**

`client.messages.batches.cancel` and `client.messages.batches.delete` share an argument list in the Anthropic TypeScript SDK, a message batch ID followed by a parameters object, but they are separate operations. `cancel` sends POST /v1/messages/batches/{message_batch_id}/cancel and returns a `MessageBatch`. `delete` sends DELETE /v1/messages/batches/{message_batch_id} and returns a `DeletedMessageBatch`.

```ts
client.messages.batches.cancel(messageBatchID, { ...params }) // -> MessageBatch
client.messages.batches.delete(messageBatchID, { ...params }) // -> DeletedMessageBatch
```